Suppose an uploaded Skill has the ID `skill_01AbCdEfGhIjKlMnOpQrStUv` and its `SKILL.md` sets `name` to `brand-format`. When a Claude Messages API request lists it in `container`, the files appear in the code execution container under `/skills/brand-format/`, because the folder follows the name and ignores the ID. Anthropic's pre-built Agent Skills follow the same rule with names like `pptx`. The general pattern for this file loading step is `/skills/{skill-name}/`.